Proposing a time for a client call, building a slide deck, and turning a meeting transcript into a prototype of a website update are all jobs that one Anthropic agent may start unprompted. It finds them by looking through the user's connected tools, email and calendar among them, over the course of the day. Drafts can be prepared inside the user's own apps, but control over what goes out remains with the user. This proactive agent for work is the standalone app Claude Duet.